**Self-clearing system messages versus user text in a tool loop**

A system message that clears itself is the way to send Claude a reminder intended for one turn only. It suits models with preserved thinking, such as Claude Opus 5.6, where deleting an ordinary `role: "system"` message makes the thinking after it invalid. It requires a model that accepts system messages. Words that the user types during a tool loop are a different case in the Claude API: they are added to the user message.